# Pre-launch checklist: enabling Resumable Messages in a new deployment

Work through these checks before a deployment turns on Resumable Messages, the beta feature that lets a paused Claude turn be continued with a resumption token.

**1. Platform.** Every listed platform has the feature in beta:

- Claude API
- Amazon Bedrock, except in AWS GovCloud
- Amazon Bedrock (bedrock-runtime), through InvokeModel only and not Converse, and not in AWS GovCloud
- Claude Platform on AWS
- Claude Models on Google Cloud, both Anthropic managed and Google managed
- Microsoft Foundry

**2. Model.** Confirm that the configured model is one of these: `claude-opus-5-6`, `claude-opus-5-5`, `claude-opus-5`, `claude-opus-4-8`, `claude-sonnet-5-6`, `claude-sonnet-5-5`, `claude-sonnet-5`, `claude-haiku-5-5`, `claude-fable-5-2`, `claude-fable-5-1`, `claude-fable-5`, `claude-mythos-5-2`, `claude-mythos-5-1` or `claude-mythos-5`.

**3. Header and terms.** The beta header is `resumption-2026-10-08`. Use of the beta falls under your agreement with Anthropic, such as the Commercial Terms of Service, together with the Beta Services section of the Service Specific Terms.

**4. Fallback middleware.** Search the code for the Claude SDK's fallback middleware. It answers a request that enables Resumable Messages with an error, and it can't be combined with the SDK's automatic resuming. Switch to server-side fallback where that is available. Under automatic resuming, a turn's first request is the only one that can fall back on the server.

**5. Existing stop handlers.** Code written from the usual instructions for tools, message threads or SDK helpers needs a second look. Once a request enables Resumable Messages, the resumption rules take the place of those features' own steps for the same stop.